The Digits plugin for Claude, according to its listing in the Claude plugin marketplace, lets users get instant answers to questions about their finances. The listing names three subjects for these questions: transactions, balances and financial statements. Claude's answers draw on the user's Digits financials, which the plugin makes available to Claude as a live data feed.